# Two operators, two starting points: upgrading self-hosted Claude Managed Agents to 0.20.0

Priya runs release 0.18.0 of self-hosted Claude Managed Agents, and Tomás runs 0.17.0. Both are moving to 0.20.0.

**What they share.** The changes grouped under "From 0.18.0" in the upgrade procedure bind both of them, because they cover 0.18.0 and all earlier releases. Both operators do the following:

- Switch to `cma-server-admin`, which ships in the new archive. The `find-message` command of the old admin CLI stopped working with 0.20.0.
- Delete the vaults and credentials that they archived on an older release. Otherwise those secrets can remain in the database or secret manager. The deletion works before or after the upgrade.
- Check which secrets to replace, since earlier releases could expose them.
- Leave `skills.store`, the setting that keeps skills in a bucket, unset for now. After servers have run with it, 0.18.0 and earlier don't start on that database, so it waits until 0.20.0 is sure to stay.

**Where they differ.** Priya can go directly to the "Stop running work" stage once that group is done, as can anyone on 0.18.0 or later. Tomás continues with the changes for 0.17.0 first.

Their timing for one beta also differs. Release 0.20.0 made `self-hosted-2026-12-01` an extra requirement for four reads under `/cma-server/`: `sessions/{id}/sandbox`, `sessions/{id}/egress`, `environments/{id}/sandbox_options` and `admin/model_requests/{message_id}`. Without it, each read returns `400`. Priya adds the value ahead of the maintenance window. Tomás, on 0.17.0, adds it only after the upgrade. Both place it in the `anthropic-beta` header of those particular requests and keep it out of their client defaults.